Claude Science (beta) became available in Claude on eligible Team and Enterprise plans, according to a December 15 update that Anthropic added to its December 2, 2026 changelog entry. The availability has a condition: an Owner must turn it on. The original entry had listed these two plans as following Pro, Max, and Ultra.